**`platform_memory_version_redacted` (Claude Compliance API)**

`platform_memory_version_redacted` is an activity type in the compliance activity feed that Claude's Compliance API returns from `GET /v1/compliance/activities`. It records that a historical version of an agent memory document was redacted. Redaction scrubs the stored content of that one specific version, but the version keeps its place in the document's history, so the history still shows that it existed. To list only these events, pass the type to the `activity_types[]` filter:

```
GET /v1/compliance/activities?activity_types[]=platform_memory_version_redacted
```